**Compaction summaries need output room on Claude Opus 5.6**

Compaction (beta) produces summaries, and the ones Claude Opus 5.6 writes are long. Too small a `max_tokens` can cut a summary off or leave it missing. Any request able to compact needs a limit of at least 16,000, rising to at least 64,000 at `xhigh` or `max` effort. These fields (compaction settings not shown) suit an `xhigh` request:

```json
{
  "model": "claude-opus-5-6",
  "max_tokens": 64000,
  "output_config": { "effort": "xhigh" },
  "messages": [{ "role": "user", "content": "..." }]
}
```